# Handoff plan for an overnight latency run in Claude Code

A developer starts `/claude-api latency-optimize` on a Claude API application and intends to leave for the evening. Timing a change sends real requests, which are billed as API usage, so several things are settled in a plan before she goes.

**The money.** The expected cost comes from two inputs: token counts, read from the application's logs or its code, and the current published pricing. A first figure marked "estimated" is acceptable. Because the night includes several runs, she approves one budget for all of them. That budget covers every run inside it and nothing beyond it.

**The size.** The recommended run is the cheapest one that can answer the question being asked.

**The specification.** The plan states what will run, how many requests it makes, roughly how long it takes, and the credential variable and base URL it will use.

**The identity.** The last two items are checked against the application's own config or code. The shell is not a reliable guide, because in a Claude Code session it may hold Claude Code's own credential variable and base URL.

Three outcomes are possible:

| Situation when she leaves | What happens |
|---|---|
| Budget approved, and the code settles the credential and base URL | The planned runs go ahead within the budget |
| Budget approved, but the code leaves the credential or base URL unsettled | That run does not happen |
| Spend declined or never approved | Nothing is billed |

Declining the spend does not end the work. The analysis continues on estimates.